# Questions about loading a custom Claude Code channel

A channel is an MCP server that pushes events into a Claude Code session. These answers apply during the research preview.

**Why won't my own channel register normally?**
Registration is limited to channels on the approved allowlist, which doesn't include custom ones. While you build and test, name your channel with `--dangerously-load-development-channels`, which lifts the allowlist requirement for that entry once you accept a confirmation prompt.

**Can I load it from a script with `-p`, or from the Agent SDK?**
No. In either case Claude Code ignores the flag and the channel stays unregistered. The flag works only in an interactive session, where the confirmation prompt can be shown.

**Where can I see which channels I passed?**
A dim notice below the startup banner lists them. For a server named `webhook` it reads:

```text
Channels (experimental) messages from server:webhook inject directly in this session · restart without --dangerously-load-development-channels to stop
```

The end of the notice also tells you how to stop the messages: restart without the flag.

**I used the flag and still got "blocked by org policy". Why?**
The flag skips the allowlist and nothing else, so the `channelsEnabled` organization policy continues to apply. Your organization admin has to enable channels before you can go on. On Team and Enterprise plans, that step is always explicit.

**Is the flag a reasonable way to try a channel from someone I don't know?**
No. It should not be used to run channels from untrusted sources.